**Claude as a co-author of Agent Skills**

Claude takes part in the most effective process for developing Agent Skills, the instruction sets it reads from a `SKILL.md` file when a task calls for them. Two abilities make this possible. Claude models can write effective instructions for agents, and they can also identify what information an agent needs to do its job. A developer therefore builds a Skill together with Claude rather than alone.